Yolanda's company supplies library shelving. She has learned that a county is planning a new branch, yet she has no idea who at the county makes the choice, and calling the main number has led nowhere.

Looking up decision-makers is one of the things Civic IQ does. Civic IQ is a listing in the Claude marketplace that offers sales intelligence for selling to US state and local government, and its data includes decision-maker contacts at an agency, by name and job title. Yolanda would name the county agency and ask in plain language, inside Claude, for its decision-makers, and Civic IQ would search its government data.

One condition affects how far she can go. Civic IQ requires an account, and while the free plan needs no credit card, it includes only limited contact lookups. If Yolanda has many agencies to work through, she should plan around that limit.